Jun's shell profile exports a variable that points to his saved list of Model Context Protocol (MCP) servers. Whenever he wants to poke at a throwaway local build, he unsets the variable first, worried that the saved list will hijack the command.

He can skip that step. In the MCP Inspector CLI, `MCP_CATALOG_PATH` names the default catalog (the file of named servers) only when the run has no ad-hoc target and no `--config` file. An ad-hoc target is a server given directly on the command line, such as a command to spawn or a URL. With the variable still exported, both of these one-off runs work:

```bash
mcp-inspector --cli node build/index.js --method tools/list
mcp-inspector --cli --config ./mcp.json --server myserver --method tools/list
```

The exported catalog becomes the default again on a run that supplies neither.